Planning which codebases an agent needs belongs before a Claude Managed Agents (beta) session begins, because the choice cannot be revised later in that session. If a task turns out to touch a repo that was never mounted, the remedy is another call to `sessions.create` with the updated list. The underlying rule: a `github_repository` resource is attached for the session's whole lifetime. Its `authorization_token` can still be rotated on the live session via `client.beta.sessions.resources.update`.